Aiko builds the Vue front end of a city library's booking site. She wants a second look at whether the pages are accessible, pleasant to use, and hold up at different screen sizes. The claude-automation-recommender skill, in Anthropic's claude-code-setup plugin, recommends a ui-reviewer subagent, a specialized Claude instance for frontend accessibility and UX review. It makes that recommendation when it detects a React, Vue or Angular frontend, a `components/` directory indicating a component library, or a user-facing UI rather than just an API project. The template is meant to catch accessibility issues, UX problems and responsive design gaps, which covers Aiko's three concerns. Its model is sonnet, and its tools are Read, Grep and Glob.